A self-hosted Agent Proxy lets Claude Tag sessions on your own runners use the connectors that the proxy supports. It is relevant when a channel rule, which attaches bundles to Slack channels by name pattern, also sets a self-hosted environment, because connectors in those bundles might not work there. The proxy doesn't cover federated connections. Those require an Anthropic-hosted environment, so Claude can't use them in a self-hosted environment whether or not the proxy is in place.